`Anthropic::BedrockClient::DEFAULT_VERSION` is gone from the Claude API Ruby SDK in the release for API version `2026-10-21`, and so is its counterpart `Anthropic::VertexClient::DEFAULT_VERSION`. Ruby code that refers to either constant has to change as part of the move to that release, since neither the Bedrock client class nor the Vertex client class defines the name any longer.